A personal trainer builds her brand around her own face. She orders a head-to-toe wide shot of herself in a gym, and the person in the result looks more like a relative than like her.

The QuickDesign skill, found in the `quickdesign` plugin of anthropics/claude-plugins-community, lists this as identity drift, one of the failure modes of the image model Nano Banana 2. By the skill's account, Nano Banana 2 is strongest at tight selfie crops, while full-body wide shots can drift on face details. Its advice is to prefer half-body or selfie compositions when identity fidelity is critical, that is, when the face must match the reference photo. Since the trainer's followers need to recognize her, she should request a half-body frame or a selfie crop in place of the wide shot.